The `tabular-review` skill in Anthropic's `corporate-legal` plugin checks the `## Matter workspaces` section of the practice-level CLAUDE.md. If workspaces are disabled, the default for in-house users, it uses practice-level context. If they are enabled and no matter is active, it asks the user to run `/corporate-legal:matter-workspace switch <slug>` or say `practice-level`. With an active matter, it loads that matter's `matter.md` and writes outputs to `~/.claude/plugins/config/claude-for-legal/corporate-legal/matters/<matter-slug>/`. The skill instructs Claude never to read another matter's files unless `Cross-matter context` is `on`.